**Q: The channel's own enable switch is clearly on, yet Claude Tag tells people it's off when they mention it. The channel is shared across two of our Grid workspaces, same Claude org. What gives?**

Look at **Respond in all channels** on your organization's **Slack** page, under **Claude's access > Channels**. In a channel shared across Slack Enterprise Grid workspaces that all belong to one Claude organization, turning that setting off means a mention can get a notice saying Claude is off instead of a reply. This can happen even where a workspace's or channel's own enable switch is on.

With **Respond in all channels** on, Claude Tag replies in such a channel using only the access and settings on the **Slack** page. No per-channel override exists.